# How to place an Agent SDK run inside your application's trace

Suppose a web service already produces OpenTelemetry traces and calls the Claude Agent SDK to handle some requests. These steps make each agent run part of the request's trace. Agent SDK tracing is in beta.

1. **Enable tracing.** Set `CLAUDE_CODE_ENABLE_TELEMETRY=1`, `CLAUDE_CODE_ENHANCED_TELEMETRY_BETA=1` and `OTEL_TRACES_EXPORTER=otlp`, along with your OTLP endpoint. Add `OTEL_LOGS_EXPORTER=otlp` for log events.

2. **Call `query()` while your span is active.** No further wiring is needed. The SDK propagates W3C trace context on its own by injecting `TRACEPARENT` and `TRACESTATE` into the environment of the Claude Code CLI subprocess. The CLI reads them and makes `claude_code.interaction`, the span for one turn of the agent loop, a child of your span. The run shows up in your trace rather than as a disconnected root.

3. **Join events to spans.** While `TRACEPARENT` is set, every OTLP event log record from the run has a `trace_id` and `span_id` matching your application's trace. Check the version, because before Claude Code v2.1.212 records emitted outside an active span carried neither field.

4. **Override the parent only when needed.** Setting `TRACEPARENT` yourself in `options.env` makes the SDK skip its automatic injection, which pins the run to the parent context you chose.

Do not test this setup by opening an interactive Claude Code session with `TRACEPARENT` exported. Interactive sessions disregard an inbound value completely. Agent SDK runs and `claude -p` runs are the only ones that honor it.